Marcus is a DevOps engineer at a travel agency. A Java team handed him an agent built on Claude Managed Agents, and he rolls it out with a shell script of his own. The command-line tools the agent relies on expect their secrets in environment variables, which adds another manual step.

Two Managed Agents features are relevant here: deployments and environment variable credentials. The Anthropic Java SDK added support for both in version 2.40.0, released on 2026-06-09.

The date alone does not identify the release. Version 2.39.0 came out on the same day but covered different ground, namely claude-mythos-5, claude-fable-5 and fallbacks on refusal. Marcus should ask the team to require 2.40.0 or later. Deployment webhook events followed in version 2.47.0 on 2026-06-30.